The infrastructure README of riv2025-long-horizon-coding-agent-demo, Anthropic's archived AWS re:Invent 2025 demo repository, lists seven best practices for its AWS CDK stack:

1. Use context variables for configuration, not hardcoded values.
2. Tag resources; all of them are tagged with Project/Environment.
3. Enable removal protection (the RETAIN policy) for production EFS file storage and ECR image storage.
4. Use Secrets Manager and never hardcode API keys.
5. Enable Container Insights for detailed metrics.
6. Set up alarms to monitor resource utilization.
7. Lock the version by pinning CDK in `package.json`.